A solo practitioner, Denise tracks her cases in one spreadsheet, her deadlines in another, and builds deposition outlines from scratch each time. She assumes that any legal tooling for Claude is designed for large firms.

The Litigation Legal plugin, used in Claude Cowork, adapts to how a person works litigation, whether in-house, at a firm or solo. It is one of twelve practice-area plugins for legal teams. On the management side, it handles the litigation portfolio: matters, deadlines, holds, demands and outside counsel. It also does the work itself, producing claim charts (patent and civil), chronologies, depo prep, privilege logs and brief drafting. Denise clicks Add on the plugin to get its skills, including /cold-start-interview, which branches by role and writes her practice profile. Where an admin manages plugins, it may not be available yet.